**Can an admin setting override the 6-year storage for Claude Code transcripts?**

*I assumed 6 years was a ceiling and custom values could only shorten it.*

It works in both directions. Local session content captured for the Compliance API (Claude Enterprise, including Claude Code on users' machines) is kept 6 years from capture by default. If the organization that ran the session has set a finite custom conversation retention period, that period replaces the default, whether shorter or longer. The setting is in claude.ai, on the Data and privacy page under **Organization settings**.

Only a period set for chats or for all data counts, and periods for projects or artifacts leave local sessions untouched. Organizations with HIPAA readiness enabled don't get the 6-year default: they get 30 days, or a shorter custom period.